**Decision Guide: Choosing a Request for Macaly Cloud**

Macaly Cloud, a plugin in the Claude marketplace, works from descriptions that the user gives to Claude. The guide below matches common needs to the example requests in the plugin's listing.

**The need is a public website.** The listing covers business websites, landing pages, portfolios and blogs. Its example is "Build a website for my business and publish it."

**The page should collect information.** For that case, the listing suggests "Create a landing page with a signup form that saves leads." Form submissions are one kind of data that Macaly Cloud keeps in its persistent database; customer records, bookings and inventory are others.

**Clients have to sign in.** Apps built with the plugin can have user accounts and sign-in, and they can let people submit and update information. The matching example is "Build a customer portal where clients can sign in."

**The business wants to monitor its operations.** Dashboards are among the custom applications that the listing names, alongside CRMs (customer relationship management systems), customer portals, booking systems and internal tools. The example reads "Create a dashboard to track orders and inventory."

**The work currently sits in a spreadsheet.** A spreadsheet or business process can become a web app that a team uses together. The request is "Turn this spreadsheet into a shared app for my team."

**An app forgets what people type.** Data stored through Macaly Cloud stays available across visits, and the listing's wording for this need is "Add a database to my app so it remembers what users enter."